**Checklist: before reporting a missing attribute on a Claude Code event**

Some attributes in Claude Code's OpenTelemetry events are present only under certain conditions. Check these cases before treating a gap as a collector fault.

- **No `identity.source` on an early event from a Claude apps gateway user.** Check whether the session opened signed out, as it can after the gateway ends the sign-in. Startup events logged before sign-in carry the anonymous `user.id` and omit `identity.source`. `managed_settings_resolved`, `plugin_loaded` and `mcp_server_connection` are among them.

- **No `workflow.run_id`.** Check whether the event came from an agent inside a Workflow tool run. The identifier, prefixed `wf_`, is set on the API and tool events those agents emit. To test it, take the run identifier from the Workflow tool result and filter events by that value, which should bring back the run's API requests and tool results.

- **No `parent_agent_id` on a subagent's event.** Check who launched the subagent. The attribute gives the `agent_id` of the agent that spawned or last resumed it, and it is left out when that agent is the main session. Also confirm that Claude Code is v2.1.310 or later.

- **No `agent_id`.** This attribute identifies the subagent that raised an event and has the same v2.1.310 requirement. Events from the main session and from in-process teammates don't carry it.

- **`workflow.run_id`, `agent_id` or `parent_agent_id` missing from a metric.** This is expected. They belong to events alone, because attaching them to metrics would cause unbounded cardinality.